Suppose a monitoring tool needs to follow a Claude Managed Agents session on Claude Platform on AWS. Under `/v1/sessions/{id}`, it may send `GET` requests to `/events` and `/events/stream`, inspect `/resources` and `/resources/{id}`, list `/threads`, open `/threads/{id}`, and read `/threads/{id}/events` or `/threads/{id}/stream`. One IAM action permits all of those reads, streams included: `GetSession`. In CloudTrail, each such request has the Data event type.